Claude Code's diff mod, the plugin behind the `/diff` pane, reads the working tree only during a fetch, its read of the repository's changes. Such a fetch runs for an open pane after an edit that landed or a shell command that ran, or before a pane opens. Two of the mod's reads have no counterpart in the built-in panel. One is a `git status` at a pane's first fetch, standing in for the change time by which the built-in dates a moved file. The other is the fetches that an open nobody asked for repeats after its first fetch did not open the pane.